**Fixing a typo in a stored scope**

A mistyped OAuth scope can't be corrected in place on a Claude Managed Agents credential that gives an agent its own identity. The scope lives in `auth`, which is fixed for type `wag` (workload authorization grants, beta). Record the values, archive or delete the credential, then create another. Recording comes first because archiving leaves `scope`, `aud_tenant` and `issuer` without values. A mistyped label is easier: `display_name` (Java and PHP `displayName`, C# and Go `DisplayName`) is editable, as is `metadata`.